**Promoting a read-only repo to write access keeps failing**

*My Claude Tag Bundle has `acme/docs` as its only read-only repo and `acme/api` with write. I sent just the write list with `acme/docs` appended. What am I missing?*

You need both lists in the request. When Update Bundle Repositories receives only one list, an entry added to it can't cover a repository that the Bundle holds in the other list. Express the move in a single body:

```json
{
  "repositories": ["acme/api", "acme/docs"],
  "read_only_repositories": []
}
```

The rule works the same way in the other direction. Each list you send replaces the stored one, so include every entry that should remain. The Claude Tag API is in beta and limited to Claude Enterprise organizations.